A 404 error from `GET /v1/files/{file_id}/content`, together with Messages requests that fail before inference when they reference the same file, is how an expired file behaves in the Claude Files API. Both effects begin when the file reaches its expiration time. To see whether expiration explains the failures, check whether the file's `expires_at` timestamp is in the past.